**Questions about omitted values and Bedrock agents in Terraform**

The `anthropic_beta_bedrock_agent` data source, in the public beta Anthropic Terraform provider, reads a Managed Agents agent on Amazon Bedrock. These answers cover what applies when a value is left out.

**Which version comes back if the lookup has no `version`?**
The most recent one. A specified version has to be 1 or higher.

**What does `model.effort` show for an agent saved without an effort level?**
It shows the per-model default, resolved at save time, so the field is always present. Effort describes how hard Claude works on each inference call, and the levels are `low`, `medium`, `high`, `xhigh` and `max`. It belongs to the `model` attribute together with `id`, `inference_geo` and `speed`.

**What speed applies by default?**
`model.speed` defaults to `standard`. The alternative, `fast`, generates output tokens significantly faster and carries premium pricing. Some models do not support it, and invalid combinations are refused when the agent is created.

**Where does inference run when `model.inference_geo` is unset?**
That field holds the geographic region for model inference. Without it, the workspace's default_inference_geo applies to requests.

**Which role can a session take when its create-session request names none?**
It can take the IAM role in `execution_identity`, an object of the form `{"type": "aws_role", "role_arn": "<role ARN>"}` that Terraform exposes as `execution_identity.aws_role.role_arn`. The field places no limit on the roles of the agent's sessions, because a request is free to name a different role. The execution role of the session's sandbox is a separate thing that this field does not describe.